**Changing or pinning the sandbox recipe's images**

By default, the version of the `cma-sandboxes` Helm chart from anthropics/anthropic-cli is also the version of the two images that it runs, and both are pulled from `us-docker.pkg.dev/anthropic-public-registry/sandboxes`. To pull from a different registry, set `image.registry`. To run a different tag, set `image.tag`. To fix each image to an exact digest, use `image.dispatcherDigest` and `image.sandboxDigest`.